`AnthropicInvalidDataException` is the exception that the Anthropic Java SDK raises for a response property that doesn't match its expected type. Under default settings, receiving such a response from the Claude API throws nothing. The exception appears only when your code directly accesses the mismatched property, so a call like `client.messages().create(params)` returns normally even if one of the response's properties has the wrong type.